Whose stream is involved decides the route through the Zoom Video SDK for Windows. Controlling the local user's own streams means going to a helper, as in `sdk->getVideoHelper()->stopVideo()`. Reaching another participant's streams means going to that participant's user object, for example one returned by `sdk->getSessionInfo()->getRemoteUsers()`. Both routes begin at the root object `IZoomVideoSDK`, which is how the Zoom plugin's singleton hierarchy guide, in Anthropic's knowledge-work-plugins repository, summarizes the SDK's navigation.